**Type-checking a Claude Code mod without writing compiler settings**

Running `tsc -p ./first-mod` against a Claude Code mod, or opening the mod in an editor, type-checks it even if you never configured TypeScript. Claude Code (v2.1.287 or later for mods, which are plugins with event hooks) places a configuration file at the mod's root, but only when the mod lacks its own. That root file inherits compiler options suited to a hooks module by extending a second, generated file: the `tsconfig.json` in `.claude-plugin/types/`.